**Briefing for IT and admins: connector permissions in Claude custom roles**

*What did Anthropic announce?* A Claude changelog entry titled "Control connector access with custom roles" says that Enterprise admins can decide which connectors, and which tools on each connector, every custom role can use. The entry lists Claude as the product, IT and admins as the department, and Enterprise as the account type.

*How fine is the control?* It works at two levels. The broader level is the connector itself, which an admin makes available to a given custom role or not. The narrower level is the individual tool on a connector, and the admin picks which of those tools members of the role can use. Both choices are made per role.

*Where is it configured?* The settings are in Organization settings > Roles. A custom role there has a Connectors tab, and on that tab the tools of a connector can be marked as allowed or blocked. Anthropic illustrates the tab with tools from the Asana connector.

*What is it for?* By Anthropic's account, an organization can now give a connector to the team that needs it and keep it limited to the tools its admins are comfortable with. For example, an admin could make Asana available to one team's custom role, allow some of its tools, and block the others.

*Which plans does it apply to?* The changelog describes this as a feature of custom roles on Enterprise plans.